The owner of a small staffing agency both sells services to new clients and hires people for them, and she would like one tool inside Claude that covers both jobs. She has a list of accounts exported from her CRM and a handful of LinkedIn URLs, and she wants to learn more about the people and firms behind them.

Crustdata: B2B Contacts, Prospecting & Recruiting is a plugin in the Claude marketplace on claude.com that fits this work. It provides people search and contact enrichment for sales prospecting, lead generation, recruiting and candidate sourcing. Given a CRM list or a LinkedIn URL, it supplies B2B (business-to-business) contact data, company data, funding and job changes. She gets it with the "Add to Claude" button on its listing.